**When I move our app to a newer Zoom Video SDK for iOS, I assume the token claims our backend issues need to stay in step with it. Is that right?**

Yes. The Zoom plugin for Claude, found in the anthropics/knowledge-work-plugins repository, says so in the iOS versioning reference of its video-sdk skill. Its compatibility note reads: "Keep iOS SDK and backend token claims aligned to same release train." Token claims are the fields carried in the token that the backend produces, and a release train is a line of releases. An iOS SDK upgrade is therefore not only a client-side change under this advice: the backend's token claims should match the same release train as the SDK in the app.